**Questions and Answers: What the Shop Plugin for Claude Includes**

*What is Shop, and where is it listed?*
Shop is a Claude marketplace plugin found at claude.com/marketplace/plugins/shop under the tagline "All your favorite brands." Users type a search in Claude, for gift ideas or snowproof boots for example, and get product recommendations drawn from local stores through to the world's biggest brands.

*How many tools does it list?*
The listing names seventeen tools, meaning the named operations that the plugin makes available to Claude. They can be grouped by the object in each name.

*Which tools concern the catalog, products, orders and the account?*
Two names refer to the catalog, `search_catalog` and `lookup_catalog`, and one refers to a product, `get_product`. The plugin also provides `search_orders` and `get_account`, bringing this group to five.

*What is provided for carts?*
Three tools are named for the cart: `create_cart`, `get_cart` and `update_cart`.

*And for checkout?*
Checkout has four tools. They are `create_checkout`, `get_checkout`, `update_checkout` and `complete_checkout`.

*Which tools remain?*
The last five are the spend-request tools: `create_spend_request`, `get_spend_request`, `update_spend_request`, `cancel_spend_request` and `complete_spend_request`.

*How do the groups add up?*
Three catalog and product tools, two order and account tools, three cart tools, four checkout tools and five spend-request tools make up the seventeen that the Shop listing shows.